Depth on a production build, or code to replicate? The answer decides between two Claude learning resources. If the goal is thorough guidance on building a common use case with Claude for production, the place to start is https://platform.claude.com/docs/en/about-claude/use-case-guides/overview, the overview of the use case guides. If the goal is replicable samples and implementations, the matching resource is the Claude Cookbook (https://platform.claude.com/cookbook).